Approval as an Enterprise Frontier Safeguards (EFS) platform on Claude models on Google Cloud (Google managed) comes from your Anthropic account team, and you request it after linking your projects. EFS is in beta. Tell the team your organization's name, whether you'll use your own encryption key, and the number of each project that will call Claude with EFS. This command prints a project's number:

```bash
gcloud projects describe PROJECT_ID --format='value(projectNumber)'
```

Accept the EFS terms for customer use when the team asks you to.